After a rebrand, Sofia inherited a folder with hundreds of exported banners, social images, and ads. Somewhere in there are files with the old logo, a slightly wrong shade of blue, or no legal line at the bottom. She has been opening them one at a time and zooming in, and her eyes give out long before the folder does.

Claude Cowork suits this check. In Cowork, Claude Opus 5.5 can read a large folder of image exports at high resolution to spot off-brand colors, outdated logos, and missing legal copy. Those three categories are the problems Sofia is hunting. Since Cowork lets her brief Claude and step away, she can hand over the folder, work on something else, and review the findings when she returns.